A freelance interface designer has finished the screens for a client's booking app. The client wants something working to try out, and the designer would like the prototype to come from the actual mockups instead of a written description of them.

If the screens were made in Figma, the Figma Connector is the link. Connectors are Claude's integrations built on the Model Context Protocol (MCP), an open standard that lets language models communicate with external systems. The Figma Connector allows Claude to access designs within Figma. With that access, Claude Code can create working prototypes of websites, applications or user interfaces based on the designs created in Figma, so the designer's mockups serve as the starting point for the prototype.